The AI Fraud Analyst is one of Inscribe's Claude-powered AI Risk Agents, described as recently launched at the time of Anthropic's case study. Inscribe CTO Conor Burke listed what it can do: "Our AI Fraud Analyst can detect fraud in images and PDFs, verify applicant details through KYC and KYB checks, uncover risky transactions, and provide auditable risk reports – all in about 90 seconds."